**`max_tokens` on a `fallbacks` entry**

`max_tokens`, when set on an entry in `fallbacks`, limits what that fallback model writes. It has a companion in `output_config.effort`, which can be set on an entry for the same purpose. Both are per-attempt caps in server-side fallback, the beta Claude API feature that retries a refused request on another model. Since the attempt that answers is billed at its model's prices, limiting that model's output is a direct way to control spend.